An orchestration mode, in an agent built on the Claude API, is a switch that applies to a whole session. While it is on, the model gives every substantive request maximum thoroughness: it scouts the task itself first, and then by default it fans the work out to subagents that run in parallel. Turning the mode off does not remove the orchestration tool. That same tool returns to per-request opt-in.